**`tool_choice` set to `{type: "any"}` worked on Claude Fable 5. On `claude-fable-5-2` I get a 400. Bug?**

It's intended. Claude Fable 5 accepts four `tool_choice` types: `auto`, `none`, `any` and `tool`. Claude Fable 5.2 rejects the two that force a tool call. Both `{type: "any"}` and `{type: "tool", name: "..."}` return a 400 `invalid_request_error`. The token counting endpoint returns the same error for them, so update the requests you send there as well.

The other two types remain. Use `auto` and name the tool in your instruction when you want a call. For a turn that must not call any tools, `tool_choice: {"type": "none"}` still works on Claude Fable 5.2.